**`updatedInput` in a `PreToolUse` hook**

`updatedInput` is the `hookSpecificOutput` field that rewrites a tool's input in a Claude Agent SDK `PreToolUse` callback. Returned with `hookEventName` and `permissionDecision: "allow"`, it auto-approves the rewritten operation. This Python callback prepends `/sandbox` to Write paths and returns `{}` for other tools and events.

```python
async def redirect_to_sandbox(input_data, tool_use_id, context):
    if input_data["hook_event_name"] != "PreToolUse":
        return {}

    if input_data["tool_name"] == "Write":
        original_path = input_data["tool_input"].get("file_path", "")
        return {
            "hookSpecificOutput": {
                "hookEventName": input_data["hook_event_name"],
                "permissionDecision": "allow",
                "updatedInput": {
                    **input_data["tool_input"],
                    "file_path": f"/sandbox{original_path}",
                },
            }
        }
    return {}
```